Five investigators at different hospitals are planning a trial together, and two already disagree about who will be listed first on the main paper. The lead investigator wants the protocol to say how such disputes get settled.

Section 10.1.11, "Publication and Data Sharing Policy," of the clinical trial protocol template in Anthropic's clinical-trial-protocol skill (anthropics/healthcare repository) is the place for it. The template says the publication and authorship policies should be described there. As an example for a study with multiple investigators, it suggests the protocol might state that an Executive Committee will be responsible for developing publication procedures and resolving authorship issues. Writers are told to refer to their specific contract, grant and/or Clinical Trials Agreements. If the details of the publication policy will appear in the study's Manual of Procedures (MOP), the protocol should refer to the MOP at this point.